An operations dashboard for a solar installer shows only a spinner while an agent prepares site reports. The developer wants to replace it with real information, and needs to know what the running agent can tell his code.

A Claude Managed Agents session (beta) sends events back to the application in three categories: session events, span events, and agent events. Together they report the session's state and the agent's progress. For example, `session.status_idle` says that the agent has stopped and is waiting for input, `session.error` reports an error, and `agent.message` carries the agent's response text.

With the Python SDK, he opens `client.beta.sessions.events.stream(session.id)`, iterates over the stream, and checks `event.type` to decide what the dashboard displays. These received events are separate from the `user.*` and `system.message` events that his application sends.